# Execution environments and interfaces in Claude Code

Claude Code, Anthropic's agentic coding assistant, separates two questions that are easy to confuse: where the work happens, and where you watch it happen. The **execution environment** is the machine on which Claude edits files and runs commands. The **interface** is the place where you send Claude prompts and see what it does, for example the terminal or the desktop app.

There are four execution environments, and they are distinguished by where your code executes: Local, Cloud, SSH, and Remote Control. Local is the default. In it, code runs on your own machine, and Claude has full access to your files, your tools, and your environment.

The interfaces form a separate list. You can reach Claude Code through any of these:

- the terminal
- the desktop app
- IDE extensions
- claude.ai/code
- Remote Control
- CI/CD pipelines

Remote Control appears in both lists, and it shows why the two terms are needed. With Remote Control, the code still runs on your machine, exactly where it runs in the Local environment, but you control the session from a browser. You use the web UI while execution and your files stay local. Seeing Claude's work in a browser therefore does not by itself tell you which machine is running the commands.

When you describe a Claude Code setup, give both halves. "Terminal, running locally" names an interface and the default environment. "Browser, through Remote Control" says that prompts go in through a web UI while edits and commands happen on your own computer.